**GitHub requests that go to Anthropic in full**

Some requests from a Claude Tag self-hosted environment are decrypted and handed to Anthropic whole: those to github.com and GitHub's API, upload, and archive hosts. Anthropic then issues them under the session's GitHub identity. A tool that isn't git gets the same treatment if it trusts the proxy's interception certificate authority (CA). A GitHub Enterprise host registered with Claude by your organization can be covered as well, even for a session whose repositories all live on github.com. This relay is what a self-hosted Agent Proxy, in public beta, does for sessions using Anthropic-managed git.